**Choosing between the built-in and custom `/ship` after nothing starts**

Suppose you type `/ship` or `/steward` in Claude Code, nothing begins, and you're told that a custom command of that name isn't loaded. Repeating the identical line launches Claude Code's built-in command rather than yours. Reaching your own command takes a new name for it followed by a restart of Claude Code. For `/ship`, the message reads `Nothing started. A custom /ship isn't loaded`, and `/steward` has a matching version.